**Q: I'm about to call the endpoint that creates a Managed Agents agent for the first time. What do I get back, just an ID?**

You get the whole agent. The Claude API's Create Agent endpoint, `POST /v1/agents`, responds with a `BetaManagedAgentsAgent` object whose `type` is `"agent"`. Besides `id`, it carries `name`, `description` and `system`, the `model` configuration, the `tools`, `skills` and `mcp_servers` arrays, the `multiagent` orchestration setting, `metadata`, the `execution_identity` that runs use, and the timestamps `created_at` and `archived_at`.

The endpoint is in beta, so the request has to include this header:

```
POST /v1/agents
anthropic-beta: managed-agents-2026-04-01
```